**Finding everything an API key spent on the Claude API**

Requests authenticated by one API key may be attributed to a user or a service account, so grouping by `actor` does not gather all of a key's cost under the key. A separate dimension follows the authenticating key whichever identity `actor` resolves to, and returns its tagged ID (`apikey_...`), or null where no key authenticated the usage. That dimension is `api_key_id`, requested with `group_by[]=api_key_id` on Get Cost By Dimension (`GET /v1/organizations/analytics/cost`, in beta).